A managing partner weighing whether to bring Claude into his research and deal groups asks what would be different once it is in place. Anthropic's guide "The AI investment firm" states an outcome for front-office research and diligence: analysts and deal teams can cover more names and deals, where "names" are the companies an analyst follows. The guide ties two concrete changes to that outcome. After an earnings release or another company event, Claude updates the model and drafts a first-take note, an initial write-up, for the analyst to review before the market opens. Analysts can also search the team's past notes and models. This is Anthropic's own description of the result, and it gives the partner wider coverage as the headline change to consider.